A ski resort's lift-status tool runs on a cloud VM, and its developer has drafted a checklist of certificate commands to run each time she builds a tunnel host. She would like the host to prove its own identity and do that work itself.

MCP tunnels on Claude Platform (research preview) recommend programmatic access for authenticating a host to the Tunnels API. In this flow the setup component, a container in the Docker Compose stack, uses Workload Identity Federation to do three jobs: fetch the tunnel token, generate a CA and server certificate, and register the CA with Anthropic.

There is one condition. The host must have an OIDC identity provider, such as a cloud VM metadata server or SPIFFE. Her VM has a metadata server, so it qualifies. The old machine in the ticket office has no such provider and would have to use the manual flow.